The platform team at a language-learning app named its deployment `lessons-bridge` and syncs it with Argo CD. A new hire, copying commands for a signing authority swap, notices that they all refer to something called `mcp-tunnel`.

The commands for replacing a Claude Enterprise MCP tunnel's certificate authority (CA) follow fixed conventions, unless a step says otherwise. Helm commands use `values.yaml` and the name `mcp-tunnel`. Docker Compose commands run in the install's deployment directory. An install with another name puts that name wherever `mcp-tunnel` appears, in every step and command, including those of related procedures that the replacement points to. A rollout check for this team becomes:

```bash
kubectl -n lessons-bridge rollout status deployment/lessons-bridge
```

Argo CD and `kubectl apply` installs, Kustomize included, follow the Helm instructions wherever the tool has none of its own. Running setup is one place where Argo CD differs: it uses a manual sync.